Why does Oren's Excel add-in use a different AWS region than the one written in the company's manifest? He supports Claude for M365 for a food distributor, and one analyst's connection disagrees with the file Oren deployed.

The manifest is only the fallback. At load, the add-in resolves configuration from three places in order of precedence: first a bootstrap endpoint (a service that returns per-user settings), then Microsoft Entra ID extension attributes (values stored on the user in the directory), then manifest parameters. Oren finds an `aws_region` attribute on the analyst's account, which overrides the manifest default, and a bootstrap response would override both.

This ordering lets one deployed manifest serve teams with different settings. With Anthropic's Microsoft Entra application, attributes carry only eight connection keys, and keys such as `entra_sso` and `graph_client_id` can come only from the manifest.